**My `checkout` hook uses `set -u` and sometimes dies on `CLAUDE_RUNNER_CLIENT_PLATFORM`. Also, where are these `GIT_CONFIG_KEY_n` variables coming from?**

The Claude Code self-hosted runner sets both for the `checkout` lifecycle hook (self-hosted environments are in public beta on Team and Enterprise plans).

`CLAUDE_RUNNER_CLIENT_PLATFORM` names the client surface that created the session, such as `web_claude_ai`, `desktop_app`, or `ios`. It requires Claude Code v2.1.229 or later and is unset when the session has no recorded or recognized surface. Under `set -u`, give it a default:

```bash
echo "${CLAUDE_RUNNER_CLIENT_PLATFORM:-}"
```

`GIT_CONFIG_COUNT`, `GIT_CONFIG_KEY_n`, and `GIT_CONFIG_VALUE_n` hold git settings that the runner fixes for the git your hook runs. They require Claude Code v2.1.280 or later.